**Q: Once I've named my statistical test for the primary endpoint in the clinical-trial-protocol skill's template, what else do I have to say about results and checks?**

Section 9.4.2 of `FDA-Clinical-Protocol-Template.md` in Anthropic's anthropics/healthcare repository has three related requests for each primary endpoint. First, describe how results will be presented, for example adjusted means (least-squares means, or LSMEANS) with standard errors, odds ratios with 95% confidence intervals, prevalence rates or number-needed-to-treat. Second, give details for checking the assumptions that certain types of analyses require, for example proportional hazards, transformations or, when appropriate, nonparametric tests. Third, describe the populations for which the analysis will be conducted, as discussed in Section 9.3, Populations for Analyses.